**Two of our Claude agents both use prompt caching, but one saves far more than the other. Is one misconfigured?**

Possibly not. Compare their turn counts first, because shorter loops re-read less and so have less to discount. Anthropic's internal, directional results show a wide range. Pricing recorded token counts with each model at its default effort, the average token cost per task without caching was 1.7 times the cached cost for Claude Haiku 5.5 on a Claude Managed Agents task set whose sessions are short. For a small Claude Sonnet 5.5 agent that triages bug reports, it was 7.3 times. If your low saver finishes in a few turns, a smaller multiple is expected.